An IT technician at a design agency supports two shared workstations, both with a damaged list of plugin catalogs. On the recently updated machine, `claude plugin install` prints `Failed to load marketplace configuration`. The other machine runs an older Claude Code release, and the same command shows no such message, so he assumes its file is healthy.

The silence proves nothing on that release. Before v2.1.246, `claude plugin install` didn't report the failure to load the marketplace configuration, which is the registry file at `~/.claude/plugins/known_marketplaces.json` where Claude Code stores added plugin marketplaces. On a version older than v2.1.246, he should open that file himself and confirm that it holds valid, readable JSON and isn't empty. From v2.1.246 on, the install command reports the load failure directly.